A retail chain names its workloads with an in-house pattern, and the developer of a store-inventory assistant must grant it Claude API access without having seen the exact identifier it will receive.

The pattern is a custom SPIFFE ID template in Idira Secure Workload Access (SWA), where a SPIFFE ID is the identifier given to a workload. Access comes from a Workload Identity Federation rule in the Claude Console, and the rule must match that ID.

Work out the ID that the template should produce and create the rule with it. Then confirm it: decode a JWT-SVID, the short-lived token carrying the ID, where the workload runs, and compare its `sub` claim with the rule. If `sub` is the ID of the workload or its spiffe-helper but the rule differs, update `subject_prefix` to match.